Anthropic's case study on Wordsmith, a maker of AI tools for in-house legal teams, describes data privacy concerns as a barrier to adopting legal AI, especially in the European Union. It says legal teams needed absolute clarity on data handling, jurisdiction controls and the ability to provide detailed security documentation to their own clients. Without those guarantees, the case study states, adoption remained impossible regardless of a tool's technical capabilities.